`is-this-a-problem`, a skill in Anthropic's product-legal plugin (anthropics/claude-for-legal), tells Claude to shape its reply by how a question matches the user's risk calibration table. A "usually FYI" match gets one line saying it is fine. A "usually requires work" match gets the work named, such as a PIA (privacy impact assessment), vendor review or claims check, along with the timeline from the table and an offer to start it. A "usually blocks" match means stopping the asker, because the matter needs a real look before anyone commits to a date. With no match, Claude is to say so and call for a human look.